**Reading the Numbers: Results Reported for Bluenote's Agents**

Anthropic's customer case study of Bluenote, which builds Claude-powered AI agents for life sciences organizations, reports several speed figures. Each measures a different thing, and two of them come from a single Bluenote client.

**Figures reported for Bluenote's agents generally**

- **50-75%** is the acceleration in regulatory and compliance document production.
- **10x faster** applies to scientists parsing complex protocols and executing their analyses.
- **Minutes** is the time the agents take to generate complex scientific documents running to multiple hundreds of pages, with in-text tables, figures and citations.

**Figures reported by Guardant Health**

Guardant Health, a precision oncology company, integrated Bluenote's agents across key operations. Kenny Speer, its Vice President of Bioinformatics Software Engineering, gave two results.

- **Minutes rather than days** is how quickly the agents generate first drafts of critical documents.
- **40-50%** is the boost in specialized workflow efficiency from QC (quality control) agents in lab operations.

**Context for the figures**

The work being automated includes regulatory submissions, clinical trial reports and quality validations, which can consume days or weeks of a researcher's time.

Human experts remain part of the process. Bluenote's agents run with guardrails and data traceability, and they highlight calls to action where experts should contribute context and review. Speer's drafting figure refers to first drafts, and he said the agents produce them "while intelligently flagging areas that need human expert review."